**Q: Where's the self-serve signup for running Claude Managed Agents on our own server? I can't find a button.**

Access to self-hosted Claude Managed Agents is by request. Contact your Anthropic account team and ask for it.

Before you do, find out whether a Claude Console organization that you belong to already has access. If one does, sign in to the Claude Console at https://platform.claude.com and switch to that organization. Signing in is only the first step, so make sure the organization with access is the one you have selected. If you had a documentation page for the product open, reload it after switching.